Anthropic's Enterprise AI Transformation Guide names five enterprises that it says are already transforming their operations with Claude: IG Group, Novo Nordisk, Cox Automotive, Palo Alto Networks and Salesforce. The list appears in Chapter 06, "Your AI transformation starts today," where the guide invites other organizations to join these companies and begin their own AI transformation.